Before a company profile goes to a busy executive, an associate wants a short list of things to confirm on the opening slide. The fsi-strip-profile skill in Anthropic's anthropics/financial-services repository (investment-banking plugin) creates strip profiles, which are company profiles for pitch books, deal materials and client presentations, and it says the first page must pass a "30-second comprehension test". Its quality checklist for that first page has four items.

The title section must carry the company name, ticker and industry. Below the title there must be exactly 4 equal quadrants. Text must be all bullets with no paragraphs, each at most 1 line long. Financials must appear in a table or a chart, but not both. A first page with a financial table and a financial chart together would fail the last item.